**Letting a reader judge how solid a speed-up is**

Whether a reported drop in Claude API latency deserves trust depends on how much testing produced it. For that reason, a before figure and an after figure are always accompanied by two counts: the tasks used and the runs made. When the run count is one, the write-up says openly that the finding is not firm, because a lone run cannot show how far timings vary between repeats. Such a single-run result is called indicative.